The AWS CLI command below resolves an account-level error on Claude Platform on AWS:

```bash
aws iam enable-outbound-web-identity-federation
```

It is the fix when each request comes back with `"Outbound web identity federation is disabled for your account"`. The command is run a single time for each AWS account, so an organization that uses Claude Platform on AWS from several accounts showing this error runs it once in each of them.